Prompt caching is one of the topics in the Code with Claude session "Getting more out of the Claude Platform". According to the session's description on claude.com, the format is live demonstration: "Through live demos you'll see what great prompt caching looks like." Caching comes first in the description's list of capabilities, ahead of the context-management techniques for long-running agents and the advisor strategy.